**Minimum versions for Python, TypeScript and Ruby to drop the old Files header?**

*Three services, all calling `client.beta.files` in Anthropic's SDKs. I'd rather upgrade than rewrite.*

The beta namespace stops sending `files-api-2025-04-14`, the header from the Files API's beta period, starting with these releases:

| SDK | Release |
| --- | --- |
| Python | 1.2.0 |
| TypeScript | 0.122.0 |
| Ruby | 1.67.0 |

Naming is identical across the three. The stable namespace is `client.files`, the beta namespace is `client.beta.files`, and beta names are passed in `betas`. Expect different responses after upgrading, because those releases return the stable shapes under `Beta`-prefixed type names. Lists paginate with `page` and `next_page`, and file objects include `expires_at`. On earlier releases, `client.beta.files` sends the old header even when you pass no betas.